**Validate tool calls** is the Inference hooks setting (Claude Enterprise) that sends `tool_call` events to the AI security server before tools run. The events might omit calls to some of claude.ai's own tools, such as those that list, search for, or suggest connectors, plugins, or skills; suggest starting research or turning on web search; search for other tools; switch to a larger model; end the chat; give Claude the user's local time; or read the user's own past chats and saved memory. Such calls and their results stay in the conversation, so the next `prompt` event, if there is one, includes them.